# Questions and Answers About the MCP Registry

**Is there an official catalog of Model Context Protocol (MCP) servers?**
Yes. The MCP Registry is the official centralized metadata repository for publicly accessible MCP servers.

**Who stands behind it?**
Anthropic, GitHub, PulseMCP, and Microsoft are among the major trusted contributors to the MCP ecosystem that back it.

**Has it reached general availability?**
Not yet. It is currently in preview, and breaking changes or data resets may occur before general availability.

**Where do I report a problem?**
Report it on GitHub at github.com/modelcontextprotocol/registry/issues.

**What does it offer someone who builds servers?**
Server creators have a single place to publish metadata about their servers. The registry also manages namespaces through DNS verification and standardizes installation and configuration information.

**What does it offer someone looking for servers?**
It provides a REST API through which MCP clients and aggregators discover available servers. Its primary intended consumers are downstream aggregators, such as MCP server marketplaces. MCP host applications should consume other MCP registries through a REST API conforming to the official registry's OpenAPI spec.

**My server is packaged on a registry that isn't supported. Will that change?**
It might. A package registry, such as npm, PyPI, or Docker Hub, hosts the code and binaries that MCP Registry metadata points to, and more of them may be supported in the future based on community demand. If you would like to build support for one, open an issue on the modelcontextprotocol/registry GitHub repository.